A journalism instructor is planning a unit on the choices that shape an AI-assisted reporting project. She wants students to design such a project responsibly and make sound decisions about it, and she is unsure which part of an AI teaching framework applies.

In Claude Academy's Teaching AI Fluency course, this is the role of the Delegation-Diligence loop: it is the loop students use for responsible design and decision making, and it sets strategic direction. The course pairs it with a second loop, Description-Discernment, which concerns the moment-to-moment conversations that build shared context with AI. Her unit therefore belongs under Delegation-Diligence. The strategic decisions students make there create the container, and the iterative exchanges with the AI fill it.